The Amazon Bedrock model ID format for the Claude 4.6 generation and later is:

```text
anthropic.claude-{name}-{major}[-{minor}]
```

It corresponds to the dateless Claude API format, with `anthropic.` placed at the front. The minor segment is optional, and major-version releases leave it out. Examples are `anthropic.claude-sonnet-4-6`, `anthropic.claude-sonnet-5`, `anthropic.claude-opus-4-7`, `anthropic.claude-opus-4-8` and `anthropic.claude-opus-5`. Claude Opus 4.6 is an exception, since its Bedrock ID still ends in `-v1`.